Back from long leave, a nurse manager finds the Claude account on her work email closed. Her employer's Claude Enterprise domain claim reached its deadline while she was away, and she never chose an option.

With no choice made, the personal account closes and will be deleted with its data, per Anthropic's data retention practices. She gets an email with a download link, which omits artifacts and original uploaded files. Claude for Teachers and FERPA-covered accounts get no link.

The link expires after 24 hours, may work only once, and opens only when she is signed in to Claude with the same email address, through her organization's single sign-on (SSO). If she can't sign in, her admin should add her. For an expired link or one that won't open, she contacts Support; an Owner of her organization may need to reach out for her.